**I set up the ai-governance-legal plugin last week, and I assumed reg-gap-analysis would alert me whenever an AI regulation changes. Is that how it works?**

No. The reg-gap-analysis skill in Anthropic's claude-for-legal repository does not track regulatory changes proactively. It describes itself as "the manual version" and runs only when you point it at a change, for example:

```
/ai-governance-legal:reg-gap-analysis "EU AI Act high-risk provisions"
```

Proactive monitoring belongs to a separate plugin, `regulatory-legal`. If that plugin is installed, it watches feeds and triggers the gap analysis automatically when something relevant changes. Without it, someone on the team has to notice the change and start the analysis by naming the regulation, pasting its text or attaching a document.